**Auto mode denials in Claude Code 2.1.268**

Auto mode denials are the cases where Claude Code's auto mode blocks an action. Version 2.1.268 improved the message that Claude receives when this happens. The message now names the rule that blocked the action. It also asks Claude to try a safer method and to finish unrelated work before stopping to ask the user.